**I've started the `Assistant` turn with my own text for ages to lock in a format. I assume that works on every Claude model, including the new ones?**

That assumption no longer holds. The technique you describe, called prefilling, is not supported on Claude 4.6 and later models. It is also unsupported on Claude Mythos Preview.

So before moving an integration on the Claude API to Claude 4.6, a later model, or Claude Mythos Preview, look for requests where you supply the opening of the `Assistant` turn, such as a leading `<report>` tag. Those need another way to control the format. The replacements are the structured outputs feature, on models that support it, and format instructions written in the system prompt.